An advertiser who wants a Google Ads campaign audit, a check that conversion tracking is valid, and a ranking of which profitable improvements to make first can get all three from a single Claude marketplace plugin. The input is either exports or authorized read-only reports. That plugin comes from the developer Automations.app and is listed as Google Ads Optimizer - Automations.app.